A team whose Claude product is limited by response time should move prompts that reduce generated text higher on its list. Users watch a streamed reply arrive, and the tokens being streamed are the delay they experience. Cutting that text addresses perceived speed and spend together. The quantity behind both effects is output tokens, which serve as the latency lever in addition to being a cost lever.